Two tools in the same Claude Enterprise organization can report one content scan reason in different forms, `credential-exposure` from one and `credential_exposure` from the other. The hyphenated form goes to requests that carry the beta header `anthropic-beta: ce-plugins-2026-09-01`, which some SDK and `ant` CLI releases send automatically. The field affected is `content_scan.reason` in the Plugins API, and its values change for a caller who upgrades to a release that leaves the header out.